**Suppose a bug in my sync job sends Claude an IP allowlist containing nothing but the job's own range. Does anything catch that?**

Nothing in the lockout check would. The IP allowlist Admin API (beta) verifies only that the new list keeps the address the request is sent from, and it makes that check only while the allowlist is on. Your buggy list includes the job's own range, so it satisfies the check, and every omitted range is removed. That one request can block your users and your other systems.

Recovery may be incomplete as well: a removed range that is over the allowlist limits can't be added back. Put your own safeguard in the job, such as comparing the outgoing list with the one you just read and stopping on unexpected removals.